Elena, a freelance web developer, works on a client's server over SSH and runs Claude Code there. Text she copies never lands on her laptop's clipboard, so she has been taking screenshots of commands and retyping them.

Outside tmux, a remote Claude Code session sends copied text as an OSC 52 escape sequence, which some terminals don't act on. Two methods get the text without OSC 52.

For a single copy, Elena holds her terminal's native-selection key while dragging, then copies with the terminal's usual shortcut, such as `Cmd+C`. The key is `Fn` in Terminal.app and `Option` in iTerm2.

For the whole session, she sets `CLAUDE_CODE_DISABLE_MOUSE=1` so that her terminal handles selection. The variable has to be set on the remote machine, where Claude Code runs.